Choosing an identifier URI for the Claude API audience in Microsoft Entra ID comes down to which format the tenant will accept. Any `https://` value must belong to one of the tenant's own verified domains, which rules out Anthropic's API address, `https://api.anthropic.com`, for most tenants. One format works in every tenant and is built from the audience app registration's client ID: `api://<APP_ID>`.